**Claude Models on Google Cloud (Anthropic managed): you build the self-hosted worker**

Claude Models on Google Cloud (Anthropic managed) supports Claude Managed Agents self-hosted sandboxes in beta with a worker that you write, instead of a prebuilt one. That worker makes direct calls to the Environments Work endpoints, authenticates with Google Cloud credentials, and receives the environment ID from you. No environment key is generated, and the `ant` worker is neither installed nor started on the worker host. Your own machine still needs the `ant` CLI or the SDK.